**Removing a Claude user profile with a gcloud access token**

Someone working in a Google Cloud project can delete a Claude user profile by passing a `gcloud` access token as the bearer credential. The project goes in `ANTHROPIC_GOOGLE_CLOUD_PROJECT` and the profile's `uprof_` ID in `USER_PROFILE_ID`; stop sending that ID first.

```bash
curl https://claude.googleapis.com/v1/projects/$ANTHROPIC_GOOGLE_CLOUD_PROJECT/locations/global/claudeOrganization/invoke/v1/user_profiles/$USER_PROFILE_ID \
    -X DELETE \
    -H 'anthropic-version: 2026-10-21' \
    -H "Authorization: Bearer $(gcloud auth application-default print-access-token)"
```

The command is the Google Cloud (Anthropic managed) version of the Delete User Profile endpoint.